Before tuning began, a homebrewing coach built on Claude proved in a trial that it could record a batch's details to memory. This round's prompt edit was meant to make it do so more often. The score rose six points, but the share of conversations with a memory write stayed at 30%.

In eval hill-climbing, where a Claude app is improved round by round against a fixed eval, the early trial is the wiring probe, run before the loop to show the mechanism can work. The per-round engagement rate, here the frequency of memory writes, is its in-loop counterpart and shows whether the mechanism did work this round.

A score that moves while the engagement rate stays put is probably noise or an artifact of the harness that runs the eval. The developer needs to find out which before stacking another change on top.